**I've used the Claude API for a while and have keys from platform.claude.com. I can just point those at Claude Platform on AWS, right?**

No. Keys created in the standard Claude Console at platform.claude.com are for first-party API access, and they don't work with the Claude Platform on AWS endpoint.

API keys for Claude Platform on AWS are generated and managed in the AWS Console, not the Claude Console. Go to **Claude Platform on AWS → API keys**, click **Generate a key**, and copy the key value.

Signing up through AWS provisions a new Anthropic organization tied to your AWS account, and keys from your existing organization don't carry over. Supply the new key through `ANTHROPIC_AWS_API_KEY`.